The qualified zero data retention (ZDR) terms for structured outputs on Claude Platform reach beyond schema-shaped responses. Under those terms, nothing from the prompts or from Claude's outputs is stored, caching is limited to the JSON schema and lasts up to 24 hours after it was last used, and Covered Models carry restrictions. A tool setting is covered too, since it runs through the identical grammar pipeline: `strict: true`, known as strict tool use.